Two pages disagree about the same run. A developer tuning a grocery-delivery support bot sees one average in `report.html` and another on her own dashboard, which pools every attempt into a single mean.

The Claude hillclimb report builder averages in two stages. It first takes a mean per case over the status-ok reps, the repeated attempts whose status is ok. It then takes the mean over cases. A custom results page uses the same method so that it agrees with `report.html`.

Suppose case A has three ok reps scoring 1, 1 and 1, and case B has one ok rep scoring 0 plus two errored attempts. The builder's way gives (1 + 0) / 2 = 0.5. Pooling the four ok attempts gives 0.75. Errored and truncated attempts are counted beside the means, never in them.